The string `"rbac_group_member"` in a Claude API response identifies the object as an RBAC Group Member. Code that reads the result of `POST /v1/organizations/rbac_groups/{rbac_group_id}/members`, the Claude Enterprise-only call that adds a User to an RBAC Group, can expect this same string in every member object, since it never varies. It is the fixed value of the `type` field on the `RBACGroupMember` object.